**`claude --dangerously-skip-permissions daemon <subcommand>`**

`claude --dangerously-skip-permissions daemon <subcommand>` runs Claude Code's `daemon` subcommand, the command group for the background-session supervisor (for example `claude daemon status`). Because of this routing, `daemon` still works when `claude` is aliased to include the flag. Just two leading flags get this treatment: `--dangerously-skip-permissions` and `--allow-dangerously-skip-permissions`. If any other flag comes ahead of `daemon`, the subcommand doesn't run.

```
claude --dangerously-skip-permissions daemon status
```